"Delete asset items" is a Zoom Contact Center Asset Library endpoint whose OAuth scope does not match the verb in its name. The granular scopes reference in the Zoom plugin (Anthropic's knowledge-work-plugins repository) maps it to `contact_center:write:asset_library:admin`. Two other deletion endpoints in the same group, "Delete an asset" and "Delete an asset category", are mapped to `contact_center:delete:asset_library:admin` instead.